**After an async Claude stream ends, I want to dump the whole response as JSON for debugging. Surely `stream=True` leaves me a finished message object somewhere?**

No. In the Anthropic Python SDK, `client.messages.create(..., stream=True)` gives you events only and builds no final message. The helper `client.messages.stream(...)` does accumulate one. Inside its async block, await `stream.get_final_message()` to receive the complete message, then call `to_json()` on it:

```python
import asyncio
from anthropic import AsyncAnthropic

client = AsyncAnthropic()


async def main() -> None:
    async with client.messages.stream(
        max_tokens=1024,
        messages=[{"role": "user", "content": "Name three rivers."}],
        model="claude-opus-5-6",
    ) as stream:
        message = await stream.get_final_message()
        print(message.to_json())


asyncio.run(main())
```

The tradeoff is memory: the low-level form uses less precisely because it skips this assembly.